Priya runs operations for a catering company. Each Monday she copies answers from a chat tool into Slack, pastes charts as screenshots, and reposts the same supplier list whenever it changes. She wants the output to arrive where her team already talks.

Claude Tag, which is Claude working inside a team's Slack channels, posts each session's result in the thread where someone asked, in the form that fits the work. A quick question gets a reply: an answer, list, or summary as a Slack message. Data, images, and generated documents arrive as a file or chart attached to the thread. Her supplier list suits a page kept current, meaning one of those forms edited in place over time, as for digests, indexes, and standing reports. Dashboards, prototypes, and reports can become a hosted page, published on claude.ai and linked in the thread. Priya starts by typing `@Claude` with her request.